**Claude Code says my plugin's packages `are not installed`. How do I get it to try again? I ran an update and it told me I'm already on the latest version.**

That wording means the plugin's dependency install can run but didn't finish, for example because it failed or timed out. Retry from your shell with the `claude plugin update` command that the note gives, or update the plugin from `/plugin`:

```shell
claude plugin update formatter@my-marketplace
```

If the retry fails, the output gives the cause.

Given what you saw, check whether `CLAUDE_CODE_DISABLE_NONESSENTIAL_TRAFFIC` is set. While it is, both `claude plugin update` and `/plugin` skip the retry and report that the plugin is at its latest version.